Finance wants a monthly number before a recipe-translation site leaves Claude Opus 5 for Claude Fable 5.2. A typical month has 10 million input tokens, 2 million output tokens, and 50 million tokens read from the prompt cache.

Prices in USD per million tokens:

| | Claude Fable 5.2 | Claude Opus 5 |
|---|---|---|
| Input | $8 | $5 |
| Output | $40 | $25 |
| Prompt cache reads | $0.20 | $0.50 |

For those three items, Claude Opus 5 comes to $50 + $50 + $25 = $125. Claude Fable 5.2 comes to $80 + $80 + $10 = $170 at identical token counts.

Input and output cost more on Claude Fable 5.2, while cache reads cost less. Cache-read prices differ by model, so the developer uses each model's own figure. Token counts may need remeasuring if thinking was disabled before, since Claude Fable 5.2 always has it on.